Marta and her brother run a two-person translation bureau. Some time ago she looked into a business subscription to Claude for the pair of them and gave up, because the smallest order she could place covered five people. She wants to know whether that has changed.

It has. On July 16, 2026, Anthropic's changelog on claude.com published an entry titled "Team plans start at two seats." It announced that a new Claude Team plan can be bought with as few as two seats, down from the previous minimum of five. Marta's bureau of two now meets that minimum. The entry shows the Team checkout stating that Team plans have a minimum of 2 seats, with 2 Standard seats ordered. The lower number applies to Team plans bought on claude.ai, in the locations where the Team plan is available.